**Your model ranking may be measuring the old prompt**

Suppose an eval places a current Claude model below the older one it was meant to replace, or shows it costing more. An outdated prompt could be responsible: current models take legacy scaffolding more literally, so leftover instructions distort both score and spend. Results gathered that way cannot be trusted to order the models. The remedy is a single inexpensive step taken before recording any numbers meant to last, namely running `prompt-audit` on the existing prompt.